**New to Claude Code here. Does every message about limits or usage credits mean I've burned through my plan?**

No. Most usage-limit errors in Claude Code do mean that a quota tied to your account or plan has been reached, but three messages work differently:

* `Server is temporarily limiting requests` is a throttle applied on the server side and has nothing to do with your plan quota.
* `Usage credits required for 1M context` is an entitlement check, meaning a check of what your plan includes, rather than a sign that a quota ran out.
* `The prompt to confirm went unanswered` means a consent prompt about spending usage credits closed without an answer. It can appear whether or not you reached a quota.